A raw search of Claude transcripts for a marker phrase can report activity where the model did nothing. The hits may come from the prompt itself, which is static text, and they make an ignored instruction look followed. To get an honest number, take away every appearance of the marker that belongs to the prompt and keep only the remainder. That corrected count is what an engagement census, the tally of artifacts each instruction demands, should report.